A bookshop's support agent works well, and its developer is nervous about swapping in a newer Claude model on the live agent and finding out from customers how it behaves. The agent runs on Claude Managed Agents (beta).

Preparation begins with the prompts. Using the new model's prompting guide, the developer drafts changes to three things: the agent's system prompt, its skills, and the messages that the app sends.

The drafts are then tried on a copy of the agent. The copy gets the new model, the draft prompts, the chosen model settings such as effort level, and the chosen advisor, which is a second model that the agent consults. The developer runs the shop's typical tasks on both the original and the copy and compares results, cost and latency. Both steps come before the update to the original agent.